**Questions and answers on the scvi-tools skill**

*Does the skill offer anything for custom Python workflows?*
Yes. The scvi-tools skill in Anthropic's bio-research plugin (anthropics/knowledge-work-plugins on GitHub) includes `scripts/model_utils.py`, whose importable functions are `auto_select_model()`, `evaluate_integration()`, `get_marker_genes()`, `prepare_adata()`, `quick_clustering()`, `save_results()` and `train_scvi()`.

*Which of those functions cluster the cells and find markers?*
Neighbors, UMAP and Leiden are run by `quick_clustering()`, and differential expression markers are extracted by `get_marker_genes()`.

*How are results measured and stored?*
Integration metrics come from `evaluate_integration()`. The model, data and plots are saved by `save_results()`.

*How many genes should go into a model?*
The skill says to use 2000-4000 highly variable genes (HVGs). Its code picks 2000 from the `counts` layer of the AnnData object `adata`, using the `seurat_v3` flavor and the batch key, and then keeps only those genes:

```python
sc.pp.highly_variable_genes(adata, n_top_genes=2000, batch_key="batch", layer="counts", flavor="seurat_v3")
adata = adata[:, adata.var['highly_variable']].copy()
```

*What does the skill recommend for spatial data?*
Where cell type deconvolution is needed, its decision tree names DestVI, and the workflow is in `references/spatial_deconvolution.md`.

*What if a trained reference model already exists?*
The tree recommends scArches for mapping a query dataset onto a pre-trained reference model. The file to read is `references/scarches_mapping.md`.